Lucia's offboarding job at a media agency logs only "400" or "403" when removing an access group from the agency's Claude Enterprise organization fails. The on-call staff can't tell one failure from another.

The fix is to log a field from the response body. For the Claude API's beta Delete RBAC Group endpoint, which deletes a role-based access control group, the endpoint-specific codes appear as the value of `error.details.error_code`. There are three: `rbac_group_grants_owner_access` (HTTP 400), `rbac_group_owner_access_unconfirmed` (HTTP 400) and `sandbox_egress_restricted` (HTTP 403). Since two of them share a status, the status alone cannot separate them. Lucia also keeps a fallback branch, because this endpoint, like any method of the API, can return the general HTTP errors too. Her log line now records both the HTTP status and `error.details.error_code`. The endpoint is available to Claude Enterprise organizations only.